**Three fallback models, streaming. The first one's request fails. Is the credit token gone?**

No. With the client-side fallback middleware (beta) in the Claude SDKs, a fallback request that fails during streaming is skipped, and the refusal's credit token moves to the next entry in your list. In your setup the second model gets the token, and if that request fails too, the third does.

When all the entries fail, you get the refusal. Keep a code path for `stop_reason: "refusal"` even with a long list. In TypeScript, the `onError` option is called when a streamed refusal reaches your code, with `kind` set to `no_credit_token`, `chain_exhausted`, or `request_failed`.

These rules are for streaming. On non-streaming requests, the handling of a failed retry differs by SDK.